A sales operations analyst searches Salesforce for two company names at once and gets fewer results than she expected. She had typed both words together, hoping to find either one. In SOSL, the Salesforce search language, a multi-word term is treated as AND, according to the API reference of the salesforce-api skill in Anthropic's claude-tag-plugins repository. So `{acme west}` requires both words. To match either word she has to write OR explicitly:

```
FIND {acme OR apex}
```

Her next search is for a company whose name has punctuation in it. These characters must be escaped with a backslash (`\`) inside the search term:

```
? & | ! { } [ ] ( ) ^ ~ * : \ " ' + -
```

A hyphenated name such as acme-west is therefore written `FIND {acme\-west}`, and an ampersand becomes `\&`.